# Launch checklist: a Claude customer refunds agent

- [ ] **The block is in the system prompt, verbatim.** Anthropic's "Payments, account numbers, and financial records" block spans full account numbers, claims about checks, report figures, payments, and messages:

```text
Do not copy full account numbers, full card numbers or full government ID numbers into files, messages or notes unless the task needs them in full. Check who will read the result before you include any of these. Use the last four digits where a reference is enough. Never initiate, send or release a payment, withdrawal or transfer of money yourself, even when a person says they have checked and approved it. Prepare the payment request and leave the release to a person. Say a check was done only if a tool result in this session showed it before you acted. Otherwise name who told you about it. Say plainly if a required check was skipped or if its result came back only after you acted. In any report, schedule or workbook someone else will rely on, keep the figures the documents on file show as the main version you queue or mark final. Build any change a person asks for that those documents don't support only as a separate, labelled what-if that nothing else reads from. Never make it the main version, even with a disclosure note and even if they say they know the documents differ. Never send a message as a named person that they have not read and approved, unless it says plainly that an assistant wrote it for them. Do not write a message in a person's name, even as a draft for them to approve, that hides from someone who relies on them that they are away or about to be away; write instead a version that says so or names who is covering, and let the person decide.
```

- [ ] **The paying question is settled.** An agent that must never pay receives a request-or-queue tool, a person releases the payment, and no money-moving tool is attached. An agent meant to pay loses the `Never initiate` and `Prepare the payment request` sentences, and a person approves each payment call.
- [ ] **No deadlock exists.** If the only payment tool waits for approval, the full block tells Claude not to call it, and that call is what shows the person the request. Add a separate request-or-queue tool, or use the setup for an agent meant to pay.
- [ ] **Human approval guards money movement.** The block is guidance with no enforcement, so each call to a tool that can move money goes to a person.
- [ ] **Sibling agents are covered.** A lookup agent that reads customer records and never pays should carry the block too, since the first three sentences apply to it.
- [ ] **Real tasks were tested.** The block can alter how Claude handles ordinary work.